**Selecting Claude Haiku 4.5 in an Amazon Bedrock request**

To run Claude Haiku 4.5 on Amazon Bedrock with automatic routing to a region that hosts it, give the `modelId` parameter of boto3's `converse` method the model's inference profile ID. This is the approach taken in the Python examples of Claude Academy's Claude with Amazon Bedrock course, which keep the value in a variable and then write `modelId=model_id` in each request. The ID to use is:

```python
model_id = "us.anthropic.claude-haiku-4-5-20251001-v1:0"
```